Handing work back to a furniture retailer, a consultant writes, "Your assembly-help chatbot now reuses its prompt, so costs should drop." The retailer's own developer has only the consultant's word and a diff to go on.

A change to prompt caching on the Claude API should ship with a cache probe so the recipient can run the before-and-after comparison personally. The probe is a scratch script for the project's stack that sends one representative request twice, byte-identical, and prints `input_tokens`, `cache_creation_input_tokens`, `cache_read_input_tokens` and `output_tokens` for both. It exits non-zero if the second request's `cache_read_input_tokens` is zero.

The retailer's developer runs it on the old code, applies the diff, runs it again and compares the usage. Each of those runs spends real tokens and may execute the project's tools, so each needs approval, plus a scratch environment if the chatbot's tools mutate state.